**Planning memo: Claude API workspace limits for an agency's largest client project**

**Background.** The agency runs each client project in its own workspace under one Claude API organization. One project, a catalog translation job, sends far more input than the rest.

**Proposal.** Set a rate limit on the translation workspace. An organization can give each workspace its own spend and rate limits to guard against overuse. Such limits only restrict: they can't raise what the organization itself is allowed.

**Arithmetic.** Assume the organization has 2,000,000 input tokens per minute for the model, and translation is limited to 1,500,000.

- While translation runs at its full 1,500,000, the remaining projects share 500,000.
- While it draws 1,000,000, they have 1,000,000.
- While it is idle at 0, all 2,000,000 is open to them.

Capacity that the limited workspace leaves unused therefore isn't locked away.

**Implementation.** Use the Rate Limits API so that the change is scripted. It can read the organization's current rate limits, read each workspace's, and set workspace rate limits.

**Verification.** Make a call with each project's credential and record the `anthropic-workspace-id` response header. Its value is the ID of the workspace that the API key or access token resolved to. If the translation job's key resolves to another workspace, its requests count against that one.

**Platform caveats.** This plan can't be applied on Claude Platform on AWS, where per-workspace rate limit configuration is not available. Spend limits have a separate gap: they aren't offered for the default workspace on either Claude Platform on AWS or Claude Models on Google Cloud (Anthropic managed).